**Four mistaken assumptions about self-hosted Claude Managed Agents**

**"Any Claude Console login includes it."** Access is granted on request, through your Anthropic account team. A member of a Claude Console organization that already has access needs to sign in to the Claude Console and switch to that organization.

**"An API call can fetch whatever the agent wrote in its directory."** The agent stores files in the working directory of its sandbox, the environment where it runs, and no API serves that directory. The transfer method is determined by what runs your sandboxes. The path `/workspace` is the working directory on Kubernetes and Docker Compose specifically.

**"With my own worker, I can send the message and copy the inputs in later."** The order is the reverse. For a worker that you start, the files go into the working directory before the message is sent. Suppose the agent should summarize `survey.csv`: place the file, send the request, and afterward read the summary from the same directory.

**"A per-session container works exactly like a worker."** When you start a container for each session, the steps are tied to the container's life rather than to the message. Stage the session's files in a directory, mount that directory as the working directory, and collect the results once the container has exited. In the survey example, `survey.csv` goes into the staging directory, and the summary is gathered after exit.